# Troubleshooting: Deleting Multiple Claude Conversations at Once

These entries apply to Claude's consumer products, such as Claude Free, Pro and Max.

**Problem: I can't find where to delete several conversations together.**
Bulk deletion happens in Recents. To get there, move your pointer over the left side of the window and select "View all". Clicking the name at the top of an open conversation is a different route: it offers "Delete" and "Rename" for that individual conversation.

**Problem: I'm in Recents, but I don't see any boxes to check.**
The selection box appears when you hover over a conversation. Place the pointer on a conversation you want to delete, then check the box that shows up. Do this for each conversation you intend to remove.

**Problem: I checked the conversations, but they are still there.**
Checking the boxes only selects the conversations. The deletion step comes afterward, when you click the "Delete Selected" button.

**Problem: I'm not sure these steps are meant for my account.**
Check which kind of product you have. The steps that Anthropic's Privacy Center publishes for deleting or renaming a conversation are written for consumer products such as Claude Free, Pro and Max, and for accounts on those plans when they use Claude Code. Claude for Work and the Anthropic API are commercial products, and Anthropic covers them in separate documentation. If you use one of those, look there for the guidance that applies to you.